# Walkthrough: tracing one key ID to its affected workspaces

Your endpoint for organization webhooks (beta, Claude API) has received `external_key.failed` with `data.id` set to `ekey_011CZkZFr7KpXc4nMgSvQh3w`. That ID names a customer-managed encryption key (CMEK), an "external key" in the Admin API. The steps are identical for `external_key.recovered`.

**Step 1: acknowledge, then validate.** Return `2xx` first. Then, using an Admin API key or an `org:admin` token, put the ID in the path:

```http
POST /v1/organizations/external_keys/ekey_011CZkZFr7KpXc4nMgSvQh3w/validate
```

**Step 2: branch on `status`.**

- `failure` whose `error` message says to try again: follow the message and validate once more.
- `failure` with a different message: move to CMEK troubleshooting.
- `success`: continue, because validation tests one workspace at most.

**Step 3: build the workspace list.** One key can serve several workspaces, so the event names none. The failure email names recently refused workspaces but might be incomplete. List your workspaces with `include_default=true` and keep those whose `external_key_id` equals the key's ID.

**Step 4: probe each one.** Your key management service (KMS) can accept one workspace and refuse another, as happens with an AWS key policy that lists workspaces. Send a Messages API request in every workspace on your list, each with an API key that can act there.

**Step 5: read the results.**

| Outcome | Reading |
| --- | --- |
| `cmek_key_disabled` | The KMS refuses Anthropic |
| `cmek_key_network_blocked` | The KMS refuses Anthropic |
| `cmek_key_unreachable` | Anthropic can't reach the KMS |
| Success | The key works, or it stopped working less than an hour ago |

Despite the word "network" in its name, `cmek_key_network_blocked` belongs with the refusals.